The effect of `disable_parallel_tool_use: true` in the Claude API is decided by the `type` value beside it in the `tool_choice` object.

| `tool_choice` type | Tool calls per response with the flag set |
| --- | --- |
| `auto` | At most one |
| `any` | Exactly one |
| `tool` | Exactly one |

The last two rows carry a condition. Types `any` and `tool` work only on models that support forced tool use, and a model without that support answers them with a 400 error.